**Monitoring shows only 200s, yet some requests were clearly declined. How?**

A refusal isn't an HTTP error. Claude Fable 5.2 runs safety classifiers, and a request that gets declined comes back with HTTP 200, so a dashboard that counts only status codes won't notice it. The signal is in the response body. There you'll find `stop_reason: "refusal"`, along with a `stop_details` object that names the policy area that fired. To track declines from Claude Fable 5.2, check `stop_reason` on every successful response, and record `stop_details` when the value is `"refusal"` so that you know which policy area was involved.